**Q: Under Zero Trust, traffic from inside our corporate network still gets lighter checks than outside traffic, doesn't it?**

No. The Zero Trust principle "never trust and always verify" rules that out. As Anthropic's guide on Zero Trust for AI agents describes it, every access request undergoes authentication and authorization regardless of where it comes from. A request sent from inside the corporate network gets the same scrutiny as one arriving from an external IP address. Being on the internal network earns a request no shortcut. This is one of three principles that define the framework, alongside assume breach and least privilege.